The dispatch screen at a dry-cleaning chain streams Claude's reading of each pickup request, and afterwards the code needs an `Order`, the Pydantic class that holds the job's details. The developer was about to gather the streamed text and decode it by hand. With version 1.x of the `anthropic` Python SDK that step is unnecessary: when `client.messages.stream()` receives the class as `output_format`, the final message exposes the parsed object as `message.parsed_output`.

```python
with client.messages.stream(..., output_format=Order) as stream:
    message = stream.get_final_message()
if message.stop_reason != "end_turn":
    raise RuntimeError(f"No structured output: {message.stop_reason}")
order = message.parsed_output
```

Keep the check ahead of the last line. `message.stop_reason` says why the reply ended, and any value other than `"end_turn"` is treated as having no structured output. The error text then records which reason it was.